**Why the Managed Agents MCP HTTP server may refuse to start**

A refusal to start on a `HOST` other than `127.0.0.1` means `ALLOWED_HOSTS` has not been set yet. That setting holds the public hostname through which clients will connect, and until it has a value the server will only run on its default loopback binding. The rule belongs to the HTTP side of Anthropic's TypeScript MCP server for Claude Managed Agents (claude-quickstarts), which also applies bearer auth plus Host and Origin checks in its entrypoint, `src/server-http.ts`.